**Accessibility and Screen Recording for Claude Code computer use**

Accessibility and Screen Recording are the two macOS permissions that computer use in the Claude Code CLI requires. Accessibility lets Claude click, type, and scroll. Screen Recording lets Claude see what is on the screen. A prompt requests both the first time Claude tries to use the computer, and it includes links to the relevant System Settings pane. Grant both, then select **Try again**. macOS may require a restart of Claude Code after Screen Recording is granted. The feature needs macOS 14 or later and is in public beta for Team and Enterprise plans.